Key expiration and IP allowlisting are two controls that reduce what a leaked Claude Developer API key can do. Expiration limits how long the key stays usable, and it is set when the key is created in the Claude Console. IP allowlisting limits where a leaked key works. It has to be turned on, and it is in beta.